**Requests that Claude Managed Agents clients could stop making**

Client code often makes a call only to prepare for another call, or to check whether something has changed. Four changes to Claude Managed Agents on July 22, 2026 reduced this kind of work.

The first concerned starting a session, which is one run of an agent. A client could pass `initial_events` on `POST /v1/sessions`, with up to 50 events of the types `user.message` and `user.define_outcome`. When the list was non-empty, the agent loop started in that same call, and the separate send-events request was no longer needed to begin work.

The second concerned agent updates. The `version` field became optional, so a client that did not care about competing edits could omit it and have the update applied unconditionally. The safeguard remained for those who wanted it: supplying `version` gave optimistic concurrency, meaning that the update was rejected with a 409 error when the version did not match.

Polling was the third target. Webhooks were extended to the lifecycle of environments and memory stores through four `environment.*` event types and three `memory_store.*` event types, so an application could react to those changes without repeatedly asking for status.

The fourth change removed a wait. Event deltas preview text while the model is still generating it, and they reached session thread streams: `GET /v1/sessions/{session_id}/threads/{thread_id}/stream` accepted the same `event_deltas[]` query parameter as the session-level stream. This showed a subagent's output early, with one limit: a connection previewed only the thread it was reading, so previewing three threads took three connections.